A file written by code execution in one Messages API request can be kept for the next request by passing back the id of the container. Continuing after a `pause_turn` calls for the same step. When no Agent Skills are involved, the Anthropic Go SDK takes that id as a wrapped string in the non-beta `OfString` variant of `Container`:

```go
id := response.Container.ID // "" when the response has no container

Container: anthropic.MessageCreateParamsContainerUnion{OfString: anthropic.String(id)},
```

With skills loaded, this variant does not apply; the id then travels beside the `Skills` list in `OfContainers`.